A freelancer's script for an online yoga studio checks Zoom every minute to see whether a class has begun. The Zoom plugin's rate-limits reference, part of Anthropic's knowledge-work-plugins repository, advises against this polling because each check uses API quota. It recommends receiving webhook events instead, so that the app is told when something changes. The pattern to avoid is a timer:

```javascript
// DON'T: Poll every minute
setInterval(async () => {
  const meetings = await getMeetings();  // Uses API quota
}, 60000);
```

The recommended pattern is a `POST /webhook` handler that checks the event name, acts on `meeting.started`, and returns status 200:

```javascript
// DO: Receive webhook events
app.post('/webhook', (req, res) => {
  const event = req.body;
  if (event.event === 'meeting.started') {
    handleMeetingStarted(event.payload);
  }
  res.status(200).send();
});
```

The studio's class-start logic goes in `handleMeetingStarted`, which receives `event.payload`.